After updating Claude Code, a QA engineer finds that the percentage on her progress bar no longer matches her own division of tokens by the model's window size. Her status line script, which reads session JSON on stdin and prints a bar at the bottom of the terminal, displays `context_window.used_percentage`. In a local session, that field is `total_input_tokens` as a percentage of her auto-compact window. Only when auto-compact is off is it a percentage of `context_window_size`. Before Claude Code v2.1.336, `used_percentage` was a percentage of `context_window_size`, which explains why her division used to agree with it. To see usage against the model's full context window again, she calculates `total_input_tokens * 100 / context_window_size` in the script. If she keeps `used_percentage`, she adds a fallback, since it may be `null` early in the session.